Before sharing an artifact (something built by describing it to Claude) with coworkers, a creator should look at what it contains, Anthropic advises. The reason is that a coworker's own version may carry over the files of the original, plus whatever saved data is visible to that coworker. The listing itself is limited to artifacts a given user is already able to open. These rules apply to the company Explore page in Claude.